A database programmer building data entry screens for a trial asks whether to include fields for name and birth date. The data protection measures in Anthropic's clinical-trial-protocol skill (anthropics/healthcare repository) leave them out. Participants receive unique subject identification numbers such as "001-001", and the study database holds no names, addresses, dates of birth (only age), or medical record numbers.

Electronic data are stored on password-protected, encrypted servers, and physical records are kept in locked filing cabinets in a secure area. Only authorized study personnel can access identifiable data. The site master log, which links subject IDs to identifiable information, is kept separately in a locked location. Data go to the sponsor by secure encrypted transmission, and routine transmissions contain no Protected Health Information (PHI). Identifiable data, such as for serious adverse event (SAE) reporting, are sent by secure methods.